A language-learning app generates flashcards in bulk, and every few hundred cards the import fails. One card has no translation, another gives its difficulty as the word "three" where a number belongs, and a third is not valid JSON at all. Several prompt rewrites have not ended the failures.

These are the symptoms that structured outputs on Claude Platform address: invalid JSON, missing fields, inconsistent types and other schema violations that survive careful prompting. The feature makes Claude's responses follow a specific schema. That matters whenever code parses the answer, because one missing field can break the step that follows.

The developer describes a card as a JSON schema, sends it in `output_config.format` with `type: "json_schema"` to a supported model such as `claude-opus-5-6`, and reads the JSON from the text content block. A mismatch remains possible in rare cases.